**Getting per-member usage and estimated cost from Claude for Government**

An organization that wants to retrieve usage and estimated cost for each member through an API first needs an owner or tenant administrator to enable a setting under Config > Admin Console, because the feature starts out off. The results identify members by name and email address. Release 2026.11.10.2 of Claude for Government introduced this as a beta, and both the feature and its setting are called **Analytics API**.